8am MyCase, the Claude plugin for 8am's MyCase legal practice management software, gives two example prompts for the Advanced MyCase plan, on which Claude can add and update records. The first is "Log 1.5 hours on the Johnson case today for drafting the motion to compel." The second combines several steps: "Move the Smith case to Discovery, add the March 3 hearing at 9am to the calendar, and create a task for Sarah to prepare exhibits by Friday." The names in both are samples.